A banker thinking of leaving a large firm to start a tiny practice wonders how much work two people can realistically carry if AI handles much of the preparation.

OffDeal's reported figures give a reference point. The AI-native investment bank uses Archie, a general-purpose agent built on the Claude Agent SDK, across every phase of the deal lifecycle. In Anthropic's case study, OffDeal reported that each banker managed 5 to 8 concurrent deals. Each banker was also equipped to meet 2 to 3 new potential clients per day, supported by AI-generated prep and materials. In its first year, the firm closed 8 deals totaling $91M in transaction value with a team of two bankers. The bankers were not working alone: OffDeal pairs them with software engineers, and these results describe that one firm.